**Filling in a feature comparison for my team. What goes in the "retention" row for Claude Managed Agents sessions?**

Two things belong there. First, sessions are stateful resources, so their transcripts persist until you delete them. Second, Claude Managed Agents, including the session threads of a multiagent session, is not eligible for zero data retention (ZDR).

Add one exception to the ZDR entry: self-hosted Managed Agents under Legacy ZDR. Both parts of that condition matter, since the exception names self-hosted use under Legacy ZDR specifically. Outside it, the status is "not eligible." Managed Agents is in beta, with the `managed-agents-2026-04-01` header.